**If I type `/deploy` in Claude Code while the work is all in `apps/web/`, the `deploy` skill I put in `apps/web/.claude/skills/` gets ignored, right? The root one wins?**

The root skill does run, but the nested one still applies. When a skill at the repository root shares its name with a nested skill (one stored in a subdirectory's `.claude/skills/`), running `/deploy` also makes Claude Code list the directory-qualified variants, such as `/apps/web:deploy`, for Claude. That list comes with an instruction to invoke the variant whose directory holds the files Claude is working on. So for work in `apps/web/`, Claude is directed to the nested skill. To run only the nested skill yourself, type `/apps/web:deploy`.